A research computing administrator at a university is preparing to build the container image that will run agent sessions on the campus cluster. Before the first build, she wonders whether she has to look up and choose a compatible tool version herself.

She doesn't. For Claude Managed Agents self-hosted sandboxes on Kubernetes, the image's Dockerfile, `sandboxes/image/Dockerfile` in the `anthropics/anthropic-cli` repository, already pins a release of the `ant` CLI that satisfies the worker's minimum of 1.32.0. That minimum exists because 1.32.0 is the first release that reads the work item's secret payload from `ANTHROPIC_WORK_SECRET_FILE` and runs without an environment key. Keeping the pinned release meets the requirement. If she changes `ANT_VERSION`, she must stay at 1.32.0 or later, because an older value builds an image whose worker refuses to start.